**Why would `AnthropicBedrock` need a custom header for an EFS project? I figured the Python SDK would have a proper argument.**

The reason is the API underneath. For Enterprise Frontier Safeguards (EFS) on Amazon Bedrock, the Anthropic SDK's `bedrock-runtime` client calls `InvokeModel`, which takes the end customer's project ID in the `X-Amzn-Bedrock-ProjectIdentifier` header. The SDK's workspace ID argument doesn't name the project, and a request with no project can be served without EFS and with no error. Install the latest SDK version and its Bedrock package, then send the header along with the linked user profile:

```python
from anthropic import AnthropicBedrock

client = AnthropicBedrock(aws_region="us-east-1")

message = client.messages.create(
    model="us.anthropic.claude-fable-5-2",
    max_tokens=128,
    messages=[{"role": "user", "content": "Hello"}],
    user_profile_id="uprof_011CZkZCu8hGbp5mYRQgUmz9",
    extra_headers={"X-Amzn-Bedrock-ProjectIdentifier": "proj_abc123def456"},
)

print(message.content)
```